**Added our new build server's range a moment ago, called the IP allowlist API from that box, got a 403. A coworker's call from a Claude sandbox also got a 403. Same cause?**

Probably not; compare `error.details.error_code` in the two responses from the Admin API's IP allowlist endpoints (beta).

Yours is likely `ip_not_in_allowed_range`, which means the allowlist is on and the calling address isn't on it. Because you only just added the range, try again later. Otherwise, send the request from an address that is listed.

Your coworker's is likely `sandbox_egress_restricted`, returned when a request comes from a Claude sandbox with restricted network access. The fix for that one is to send the request from outside the sandbox.